While testing new AWS roles at a solar-panel quoting company, an administrator notices that the reviewer role lists everything under `transcripts/`, including files unrelated to anything Anthropic asked about.

The bucket is the Amazon S3 Case bucket for Enterprise Frontier Safeguards (beta) on Claude Platform. Beyond `transcripts/flagged/`, the rest of `transcripts/` can hold requests that don't lead to a Safety Case, which is Anthropic's request to investigate a set of messages. Limiting `s3:ListBucket` to the needed prefix with an `s3:prefix` condition closes that gap.

Anyone who reads needs:

- `s3:GetObject` on the prefix
- `s3:ListBucket` on the bucket, with that condition
- `kms:Decrypt` on the bucket's key

A reviewer who writes responses needs two more:

- `s3:PutObject` on `review-responses/*`
- `kms:GenerateDataKey` on the key